`availableModels` in managed settings is how an organization without a Claude Enterprise plan restricts the models that Claude Code users can pick. That includes organizations whose members authenticate through the Anthropic API, because the Claude Console offers no model restriction control. Adding `enforceAvailableModels` extends a non-empty list to the Default option in the `/model` picker:

```json
{
  "availableModels": ["sonnet", "haiku"],
  "enforceAvailableModels": true
}
```